Anthropic's Claude Tag guide for startups gives a starter instruction for self-serve data channels in Slack, and part of it covers checking and correcting. Before explaining a change, Claude is told to look at recent incidents, releases and Slack discussions. For anything important, it should share its plan or SQL before running it. Answers should separate what Claude verified from what it assumed and end with any open data quality warnings. If someone finds a mistake, Claude drafts a fix for a data team member to review, and if a question comes up twice, it suggests scheduling it.